Millions of transactions per second, with response times under 100ms, is the performance that Anthropic's financial services guide to building autonomous AI agents claims for one of its fraud detection designs. To examine transaction patterns, merchant profiles and customer behavior as activity happens, the design combines Amazon Kinesis Data Streams with streaming inference from Claude in Bedrock. The guide's name for this capability is real-time transaction monitoring.